Developers at a game studio keep noticing that their Claude Code plugins fall behind the latest release, although auto-update is on for the marketplace. They work in local Code sessions of Claude Desktop on third-party (3P), behind a strict firewall.

Automatic plugin updates need network access that the app's **Egress** list, its computed allowlist, can leave out. The firewall must allow the host of each plugin marketplace that has auto-update on, and also the hosts that its plugins come from, such as `github.com`.

Some of the studio's engineers also work on a build server over SSH. In Claude Desktop 20.3155.0 or later, or 19.39161.0 or later with the Enterprise Admin Console, an SSH host also needs to reach these marketplace and plugin hosts for the plugins installed on it. The firewall rules have to cover the build server as well as the laptops.